**Scope of the `Anthropic-Allowed-Tenant-Ids` restriction**

The `Anthropic-Allowed-Tenant-Ids` header, injected by an agency's network proxy, restricts which Claude for Government tenants can be reached from that network. Its reach ends at Claude for Government traffic. The header does not govern access to `claude.ai`, the separate host used by personal Claude accounts, so configuring this tenant restriction neither allows nor blocks visits to `claude.ai`.